**Claude says it "can't verify whether it includes guests" in one of our Slack channels. I don't see any guests in there. What's triggering this?**

The trigger is that the channel spans more than one workspace in your Slack Enterprise Grid while guest access is restricted. Restricting Claude in channels that include Slack guest accounts is the default. Under that restriction, the first thing Claude Tag may reply in a cross-workspace channel is "This channel is shared across multiple workspaces, and Claude can't verify whether it includes guests, so Claude can't respond here." The wording says Claude can't verify the guest status, not that it found one.

Mention Claude in an internal channel belonging to a single workspace, or in a DM, instead.